**Q: Do the tool restrictions in my agent's definition apply when I run Claude Code with `--print`, or only in interactive sessions?**

A: They apply in both as of Claude Code 2.1.119. That release made `--print` mode honor the `tools:` and `disallowedTools:` fields in the agent's frontmatter, matching how interactive mode behaves. A related change shipped in the same version: `--agent <name>` began honoring the `permissionMode` in the agent definition for built-in agents. So 2.1.119 covers two parts of an agent's definition, the tool lists under `--print` and the permission mode when a built-in agent is selected with `--agent <name>`.